**Organization scope and project scope in Sentry's REST API**

The `sentry-api` skill in Anthropic's claude-tag-plugins repository lists Sentry endpoints under two roots, both addressed by slug.

| Need | Under `/api/0/organizations/{org}/` | Under `/api/0/projects/{org}/{project}/` |
|---|---|---|
| The object itself | GET for details | GET, PUT, DELETE |
| Environments | `environments/`, seen across the org | `environments/`, reported by the project |
| Issue search | `issues/` | `issues/`, same query grammar |

For listing, `GET /api/0/organizations/` shows the orgs visible to the token, while `GET /api/0/projects/` shows accessible projects across orgs. One org's projects come from its `projects/` sub-path, which takes `cursor` and `query`.

The organization root also offers `repos/`, the linked source repos used for commit and release linking, and `tags/{key}/values/`, the distinct values of a tag key across the org.

The project root offers `keys/` (client DSNs, GET or POST), `releases/`, `filters/` (inbound data filters) and `users/` (users seen in error events, with `query` on email, id, ip or username). A project PUT can include `name`, `slug`, `platform`, `subjectPrefix` and `resolveAge`. Event counts over time come from the project's `stats/`, with `stat` set to `received`, `rejected` or `blacklisted`, plus `since`, `until` and a `resolution` of `10s`, `1h` or `1d`.

Issue search at either scope takes `query`, `cursor`, a `limit` of up to 100, repeatable `project` (numeric ID or slug) and `environment`, and either `statsPeriod` (for example `14d` or `24h`) or ISO-8601 `start`/`end`. Results sort by `date`, `new`, `freq`, `user`, `trends`, `inbox` or `recommended`. Bare short IDs work in `query` with `shortIdLookup=1`.